**Having the briefing ready before you sit down**

A morning briefing can be waiting at 8am and a wrap written at 6pm every weekday, with no manual run. In the Claude Cowork example, `/start` (the briefing skill) and `/update` (the wrap skill) draw on Calendar, Slack and Gmail, and both append to today's file in the Daily folder. The user can ask Claude:

```
Set up a scheduled task: run /start every weekday at 8:00am and /update every weekday at 6:00pm, both writing to Daily/<today>.md.
```

Opening Scheduled in the sidebar is the other way to set this up. The feature is called a scheduled task.